The git proxy in Claude Managed Agents (beta) runs on Anthropic's side and authenticates traffic to a repo mounted as a `github_repository` resource. `git pull`, `git push` and GitHub REST calls against the attached repository pass through it, and it injects the resource's `authorization_token` only after the request has left the sandbox. The token is never put in the container, so code running there, agent-written code included, has no way to read or exfiltrate it.